**A security sensor inside Claude's virtual machine**

A security operations engineer at a university runs the campus threat-monitoring software inside the virtual machine that Claude Desktop on 3P uses. He assumed it would pick up the proxy pinned for the app, but nothing from it appears in the proxy logs.

That software is an endpoint detection and response (EDR) sensor, and Claude Desktop on 3P gives it no proxy settings. The managed keys `egressProxyUrl` and `egressProxyPacUrl` aren't passed to it, nor is the proxy that the app takes from the OS settings.

This differs from the sandboxed shell, where commands in tasks on macOS and Windows do follow the pinned key or the OS proxy settings. He stops adjusting the Claude Desktop keys and plans the sensor's network route as a separate job, without counting on the app to supply one.